`budget_reached` and `retries_exhausted` are stop reasons that a Claude Managed Agents (beta) `session.status_idle` event can carry. A loop following dynamic workflow runs leaves an idle only on `end_turn` with no run open, and it waits at every other idle. These two stop reasons therefore need handling that you write in the idle branch. The comment in this Python case marks the place, with `open_runs` as the set of open run IDs:

```python
case "session.status_idle":
    if not open_runs and event.stop_reason.type == "end_turn":
        break
    # Any other idle: still waiting. Handle budget_reached and retries_exhausted here.
```